A developer who wants Claude to return an article summary, a list of named entities or sentiment scores as well-structured JSON can describe the desired shape as a custom tool. The field names and types go in the tool's `input_schema`, and the input that Claude generates for the tool call becomes the JSON data. Worked Python examples of this approach, run on `claude-haiku-5-5` through the Claude API, appear in the Claude Cookbook recipe "Extracting structured JSON using Claude and tool use", dated April 3, 2024.